Search results, the Claude feature for citing a developer's content through `search_result` blocks, has stable status. It is stable on the Claude API, Amazon Bedrock, Amazon Bedrock (bedrock-runtime), Claude Platform on AWS, Claude Models on Google Cloud (Anthropic managed), Claude Models on Google Cloud (Google managed) and Microsoft Foundry. The feature is eligible for ZDR (zero data retention), and restrictions apply to Covered Models.